**When trying every credential still doesn't remove the admin**

You attempt to remove an admin from your Claude Console organization with one credential, retry with another, and the request fails each time. The credential may not be the cause. A small number of Console organizations receive a 400 error for this request with any credential, which is a known exception to the rule that the Admin API can remove Console admins when the right credential is used. Treat the person as still having access until a removal succeeds.